Two testers join a web session in a new interview-practice tool, and neither can see the other's face. The front-end developer, Aiko, types the question many Zoom Video SDK developers ask: "Why is remote video not showing?" The Zoom plugin's forum-questions reference, in Anthropic's knowledge-work-plugins repository, lists that question alongside "How do I render self-view / peer video?" Its answer pattern emphasizes event-driven rendering, which means the app listens for SDK events and renders in response to them. The events it names as examples are `user-added` and `peer-video-state-change`. It also prefers `attachVideo()` and `detachVideo()` where they are supported, which it notes as Web. Since Aiko's tool is on the Web, she checks that it listens for those events and uses those two methods.